# How-to: a TypeScript agent that chats, calls tools, and can be cancelled

This guide assumes a TypeScript SDK message thread helper named `thread`. Message threads are a beta feature (header `message-threads-2026-08-12`) on the Claude API, Claude Platform on AWS, Claude Models on Google Cloud (Anthropic managed), and Microsoft Foundry. They store the conversation briefly so that later requests carry only new messages.

**1. Stream ordinary turns.** Call `thread.stream(...)` and take the completed response from the stream with `stream.finalMessage()`. Python's equivalent is `stream.get_final_message()`, and Ruby's is `stream.accumulated_message`.

**2. Handle cancellation.** A response is recorded when the stream reaches `message_stop`. If the user cancels sooner, leave the loop or call `abort()`. Ending the stream frees the thread for its next turn.

**3. Run tools inside the same conversation.**

```typescript
const runner = thread.toolRunner();
```

This beta tool runner works on the existing thread. Java spells it the same way, PHP uses `$thread->toolRunner()`, C# uses `thread.ToolRunner(tools)`, and Go uses `thread.NewToolRunner(tools)`.

**4. Run a side job with no thread.** The tool runner uses a thread by default. To turn that off, say so when creating it: `toolRunner({ ..., thread: false })`. Go sets `BetaToolRunnerParams{DisableThread: true}`, and Java uses `ToolRunnerCreateParams.builder().thread(false)`.

**5. Get typed results.** If the agent returns structured output, supply the format when the helper is created, then call `thread.parse(...)` for the parsed result. Python uses the same method name. No later turn can change the format. Java reaches the same goal by creating the helper with `thread(...)` and `outputConfig(MyClass.class)`, and C# with `client.Beta.Messages.Thread<T>(...)`.